The logo for Hye-jin's Model Context Protocol (MCP) server lives on a file host she does not administer. The host returns the PNG with a generic content type, and she cannot change that setting.

The optional `mimeType` property on an icon, defined in MCP proposal SEP-973 (created 2025-07-15, status Final), exists for this case. It is an override for when the server's MIME type, the label that identifies a file's format, is missing or generic. The value should be a valid MIME type for the icon file, such as "image/png" or "image/svg+xml":

```typescript
const icon: Icon = {
  src: "https://example.com/logo",
  mimeType: "image/png",
};
```

Clients MUST still take steps to ensure the icon URL comes from the same domain as the client/server or a trusted domain. Hye-jin checks the current MCP specification for any later changes.